**Confirming that the egress gateway swaps in the real secret**

To verify that secrets stay out of the sandbox yet still authenticate requests on a self-hosted Claude Managed Agents server, compare what the agent sees with what the service receives. Take an environment variable credential named `GITHUB_TOKEN` for `api.github.com`, and start a session using its vault. Have the agent run `curl -sS -H "Authorization: Bearer $GITHUB_TOKEN" https://api.github.com/user`. Getting the GitHub account's profile back shows that the egress gateway, the sandboxes' internet proxy, replaced the placeholder with the token. Running `printenv GITHUB_TOKEN` in the same sandbox reveals only that placeholder, which begins with `cma_ph_`.